**Q: We cap token use in Claude Desktop on 3P. I assumed Code gets its own allowance, and that a long-running turn can finish once it has started. Correct?**

Neither assumption holds. The token budget defined by `inferenceMaxTokensPerWindow` and `inferenceTokenWindowHours` is a single budget shared across chats, tasks and Code sessions, so tokens spent in a chat or a task come out of the same pool that Code draws on. Claude Desktop on 3P also enforces it at two points: before each turn begins, and while a turn is running. Passing the check at the start doesn't exempt a long Code turn from the budget. Both keys are always applied, so user-level Claude Code settings and a separately deployed `managed-settings.json` can't override them.